A field geologist on a Max plan moves among a Linux laptop, a Mac, an iPad browser, and an Android phone. The redesigned Claude layout shows up on some of them and not on others, and she wants to know which devices can display it.

That layout is the new look, in beta and rolling out gradually on Free, Pro, Max, and Ultra plans. It is available in recent versions of Chrome, Edge, and Firefox, in Safari 26 or later on Mac, and in Claude for Mac. Claude for Windows and Claude Desktop for Linux have it at version 6.0 or later.

It isn't available in phone or iPad browsers or in Claude for Android, which rules out two of her setups. On the laptop she needs Claude Desktop for Linux 6.0 or later, or a recent supported browser.